A Zoom API error with code 429 and the message "Too many concurrent requests. A request to disassociate this user has already been made." points to a concurrency conflict. Zoom permits a single DELETE at a time against one userId, and while a POST to `/v2/users` is in progress, GET, PATCH, PUT and DELETE are blocked until it finishes. The Zoom plugin in Anthropic's knowledge-work-plugins repository documents these single-concurrency rules under the name lock-key in its "Rate Limiting Strategy" page.